**Migrations run under their own DB role. Anything to do at upgrade time?**

*Self-hosted Claude Managed Agents. The role that runs migrations isn't the one our servers connect with.*

Yes, and it applies to every upgrade. Your servers need privileges on new tables in order to start, so you have to name the role that should receive them. The setting depends on how you deploy:

- **Kubernetes:** set `migrate.grantTo` in the server values file.
- **Docker Compose:** set `store.migrate_grant_to` in `compose.config.yaml`.

In both cases the value is the database role that your servers use, not the migration role. Make the change in the new release's files while the old release is still running.